**Decision guide: which model does the household get scored against?**

These branches come from Step 3 of portfolio-rebalance-review, a skill in Anthropic's Claude for Financial Advisors plugin. An IPS is the household's investment policy statement, and drift is the gap between current and target allocation.

**Is BlackRock Advisor Center connected?** If so, Claude takes the lineup and the chosen model's holdings from it. If not, it uses a model definition from the advisor. With nothing supplied, it states that and drops the mapping rather than assuming a model.

**Does the household have its own IPS?** Then models feed only the Step 3 mapping. A model from the model-research platform does not automatically become the drift target.

**Did Step 2 take its target from an assigned or advisor-selected model?** Then Step 3 scores against that same model, never a different one.

**Is no model assigned?** The advisor picks. Advisor Center returns the firm's entitled models in bulk, and Claude is told not to recite them. It offers a short shortlist that brackets the household's actual asset-class split and names what each model is for. Claude never selects a model or risk profile and never falls back to stock risk-based sleeves. The mapping stays out until the advisor chooses, while the rest of the review carries on. Any BlackRock-sourced model or fund suggestion is presented as an option Advisor Center is offering, not as Claude's recommendation.

**Did the chosen model come back with holdings?** The skill warns that a model outside the firm's entitlement returns no error, only empty holdings, a zero weight total and ordinary-looking metadata. Claude verifies that holdings exist before scoring, since a zero target skews every drift figure the same way.